**Stripping a live key out of a shell command before Claude Code runs it**

Suppose Claude Code is about to run a Bash command containing something that looks like a live `sk_live_` key. The key can be swapped for a placeholder first, with the cleaned command shown for approval. The mechanism is a PreToolUse hook, a script that fires ahead of the tool call. Install `jq`, save the following as `.claude/hooks/redact-secrets.sh`, run `chmod +x` on it, and register it for the `Bash` matcher in `.claude/settings.json`:

```bash
#!/bin/bash
jq 'if (.tool_input.command // "" | test("sk_live_\\w+")) then {
  hookSpecificOutput: {
    hookEventName: "PreToolUse",
    permissionDecision: "ask",
    permissionDecisionReason: "Replaced a live key with a placeholder",
    updatedInput: (.tool_input | .command |= gsub("sk_live_\\w+"; "REDACTED"))
  }
} else empty end'
```